Automatic prompt caching is the form of Claude prompt caching that the top-level `cache_control` field turns on. Amazon Bedrock's `bedrock-runtime` endpoint, which serves the `InvokeModel` and `Converse` APIs, does not support it. Prompt caching as a feature is still supported on this endpoint, and the way to use it is to set explicit cache breakpoints in place of the top-level field.